**Hi! I've been building a small side project on the Anthropic Rust SDK and have an idea for improving it, plus a question I couldn't settle. Neither is a bug. Is there a place for that kind of thing?**

Both belong in a GitHub issue. Questions, suggestions and bug reports for the Anthropic Rust SDK (the `anthropic` crate) all go to the issue tracker of its repository, `anthropics/anthropic-sdk-rust`:

https://github.com/anthropics/anthropic-sdk-rust/issues

The reference at https://docs.rs/anthropic may also help with your question. Since the SDK is in beta and minor releases before version 1.0 can include breaking changes, it helps to mention in the issue which version of the crate you're running.